Elena, a frontend developer at a shoe retailer, draws product cards by parsing the assistant's replies, and the parser keeps breaking. Her page also sends the customer's user id with every message, and the server rebuilds state each time.

Both habits appear as findings in the `/review-commerce-agent` command of the commerce-builder Claude Code plugin, each paired with a pattern from the `anthropics/commerce-agents` reference.

For the interface, the reference uses a tool per component, filled on the server, with one `ui` event each. The modules are `commerce_common/presentation.py`, the role's `enrichment.py` and `tools/presentation.py`, and `examples/web-shared/protocol.ts`; the commerce-ui-tools skill covers them.

For sessions, the principal, the identity the session acts for, is bound at session start, and state is saved with the session. That code is in `examples/demo_common/sessions.py`, covered by rules 8 and 10 of the commerce-trust-safety skill.